Halfway through repairing Claude Code after npm 12 skipped its postinstall step, a graduate student hits a permission error. The reinstall command below stops with `EACCES`, and her habit is to type it again with `sudo` in front.

```bash
npm install -g @anthropic-ai/claude-code@latest
```

Using `sudo` would only postpone the problem. Claude Code runs npm without `sudo` when it updates itself, so automatic updates would fail in the same way. She should switch to Claude Code's native installer, whose updates don't use npm, and then uninstall the npm package:

```bash
curl -fsSL https://claude.ai/install.sh | bash
```

The same advice applies when `EACCES` comes earlier in the repair, while updating npm itself with `npm install -g npm@latest`.